**Q: EDEN-AMP: what does it output, and against which bacteria?**

EDEN-AMP generates novel antimicrobial peptide (AMP) candidates with predicted potency against 11 drug-resistant bacterial strains. It is the antibiotic design capability of the EDEN by Basecamp Research connector, which gives Claude access to EDEN, Basecamp Research's biological foundation model. Three of the 11 strains are named in the Claude marketplace listing: MRSA, Acinetobacter baumannii and Pseudomonas aeruginosa. The potency attached to a generated candidate is a prediction from the model. Among the connector's tools is `generate_antimicrobial_peptides`, and the connector as a whole is for research use only.